**Decision guide: what the `edgartools-sec-data` skill says to do when…**

`edgartools-sec-data` is a skill in the Research Desk workshop of Anthropic's anthropics/cwc-workshops repository. It teaches an agent to pull SEC EDGAR data with the `edgartools` Python package. In the code below, `company` is an object such as `Company("NVDA")` and `filing` is one of its filings.

**…the task touches SEC filings, 10-K/10-Q data or company financials.** Use the skill. The package is already installed, so write a script or run `python -c`. Fetching sec.gov pages by hand is not the method.

**…the user asks for "the most recent filing".** Compare the latest 10-K with the latest 10-Q and take the more recent one.

**…the company is a foreign private issuer.** Expect a 20-F instead of a 10-K.

**…the question is how the company's stated risks changed.** Run a year-over-year risk-factor diff. The list from `company.get_filings(form="10-K")` is sorted, so take its first two filings, pull Item 1A (Risk Factors) from each, and compare the two.

**…the question is about insider activity.** List the Form 4 insider transaction filings with `company.get_filings(form="4")`.

**…an attribute or method is not there.** The package's API surface evolves. Inspect the object with `dir(obj)` or `help(obj)`, or fall back to `filing.text()` and targeted searching. A fallback has to be noted in the output.

**…another request to EDGAR looks tempting.** Keep requests to what the task needs. The library caches everything within the session.